**No request goes out, and the output stays**

A build running as an async tool call has printed a few more lines, and your Claude Messages API loop chooses not to pass them on now. Discarding those lines would be wrong, and so would calling the API anyway. Retain the output in your application and make no request. That is the required handling whenever an async tool loop skips a progress update, the interim result for a call that hasn't finished.